**MCP App in Claude. Border radius tokens. Which sizes exist?**

Six. Claude's host client passes these radius tokens to MCP Apps as CSS custom properties that hold border radius values:

| Token | Value |
| :- | :- |
| `border-radius-xs` | `4px` |
| `border-radius-sm` | `6px` |
| `border-radius-md` | `8px` |
| `border-radius-lg` | `10px` |
| `border-radius-xl` | `12px` |
| `border-radius-full` | `9999px` |

From `xs` to `xl` the scale climbs in 2px steps, starting at 4px and ending at 12px. The `full` token sits far outside that range at 9999px. To apply one, write something like `border-radius: var(--border-radius-lg);`, which gives a 10px corner.